**We run everything under a single Claude API organization today. What should we weigh before enabling HIPAA readiness on it?**

Scope and permanence. HIPAA readiness, Anthropic's arrangement for processing protected health information (PHI) through the Claude API, is enforced at the organization level, so it governs the whole organization you enable it on. It's also irreversible: after enablement the configuration is permanent, and an administrator can't disable it.

Together, those two points mean your general-purpose workloads would stay under HIPAA readiness for good. In a HIPAA-enabled organization, a request can be refused with a `400` error when it includes ineligible features such as `code_execution`. If your company needs both HIPAA-ready and general-purpose API access, use a separate organization for each.